Kenji's company keeps its AWS workloads in one particular region, and he plans to point the desktop app there too. He has a shortlist of Claude models for his design team, but he has not checked whether AWS offers them in that location.

That check comes first when deploying Claude Desktop on 3P with Amazon Bedrock. The app's Amazon Bedrock region is set by `inferenceBedrockRegion`. Before enabling any models, Kenji opens [AWS's list of models by region](https://docs.aws.amazon.com/bedrock/latest/userguide/models-region-compatibility.html#model-regions-anthropic) and confirms that each Claude model he intends to deploy is offered in the region he plans to set. Once that is confirmed, he enables those models in the AWS account that hosts Amazon Bedrock.